**Where do argument checks go in a Claude API tool loop: before the call, or is catching exceptions afterwards enough?**

They go before the call. Your application runs the tools that you define, so it should always validate the input Claude produces before executing anything. For a `get_weather` tool with a required `location` string and an optional `unit` enum, a plain Python check looks like this:

```python
def check_weather_input(tool_input):
    if not isinstance(tool_input.get("location"), str):
        return "location is required and must be a string"
    if tool_input.get("unit", "celsius") not in ("celsius", "fahrenheit"):
        return "unit must be celsius or fahrenheit"
    return None
```

If the check fails, skip execution and return the message to Claude so it can adapt. Streaming adds another reason to check: setting `eager_input_streaming: true` on a tool turns off the API's default buffering and validation of that tool's parameters, although on Claude Opus 5.6 and Claude Sonnet 5.6 a tool that also sets `strict: true` is still checked.